A pet-boarding app's admin screen needs a row for each recurring agent job: an identifier, whether it is on, and when it last ran. The developer wants to know what a brand-new job will put in those columns.

These jobs are scheduled deployments in Claude Managed Agents (beta), and the create call returns a deployment object. An example response for one just created:

```json
{
  "id": "depl_01xyz",
  "status": "active",
  "paused_reason": null,
  "schedule": {
    "type": "cron",
    "expression": "0 20 * * 5",
    "timezone": "America/New_York",
    "last_run_at": null,
    "upcoming_runs_at": [
      "2026-05-09T00:00:00Z",
      "2026-05-16T00:00:00Z",
      "2026-05-23T00:00:00Z"
    ]
  }
}
```

The `id` fills the first column and `status`, here `"active"`, fills the second. Both `paused_reason` and `schedule.last_run_at` are `null` in this example, so the screen has to handle empty values. The `schedule` also repeats the `type`, `expression` and `timezone` that were sent.